The `ncr-writeup` skill in Anthropic's Claude for Manufacturing plugin says that an escape, meaning a nonconforming part that reached a customer, usually starts a contractual notification window. It describes the window as often 24 to 48 hours in automotive and aerospace. In the skill's view, missing that window is a bigger problem than the defect itself: a defect is a quality event, while a missed notification is a breach, and it is the thing that costs an approved-supplier status.